**How do I send an unauthenticated request from the PHP SDK now?**

*Setting `'extraHeaders' => ['X-Api-Key' => null]` used to do it. After upgrading, the key rides along anyway.*

The PHP SDK for Claude API version `2026-10-21` puts the key in `Authorization`, so nulling `X-Api-Key` has stopped keeping it off. To send a request with no credential, null the header that holds it:

```php
'extraHeaders' => ['Authorization' => null]
```

If you did this for the whole client, remove `Authorization` in a middleware.

Per-request key swaps need the same update. `'extraHeaders' => ['X-Api-Key' => $otherKey]` now sends both the client's key and the other one. Set `Authorization` to `"Bearer {$otherKey}"` to send another key with one request.